**Brave (AppleScript): a browser-control extension for Claude**

Brave (AppleScript) is an extension listed in the Claude marketplace on claude.com. Its one-line summary reads "Control Brave Browser tabs, windows, and navigation", and the listing carries an "Add to Claude" button. The extension allows Claude to interact with Brave Browser in four areas: tab management, navigation, page content reading and browser automation.

The word in parentheses names the mechanism. Brave has an AppleScript API, a programming interface through which software can direct the browser, and the extension uses that API to control Brave programmatically.

Claude reaches these capabilities through tools, which are the named actions that an extension makes available. Brave (AppleScript) provides ten of them, listed in this order:

1. `open_url`
2. `get_current_tab`
3. `list_tabs`
4. `close_tab`
5. `switch_to_tab`
6. `reload_tab`
7. `go_back`
8. `go_forward`
9. `execute_javascript`
10. `get_page_content`

Although the extension carries the Brave name and depends on Brave's API, it is not presented as a product of the browser's company. The marketplace listing includes this disclaimer: "This extension is not affiliated with or endorsed by Brave Software, Inc."